Comparing a new synthesis with earlier studies and findings, and then publishing it to the user's research repository, are steps that depend on a connected tool. Anthropic's Design plugin has Claude search for that prior research and publish the result when a knowledge base connector is connected. Both instructions are in the plugin's `/research-synthesis` skill, under the placeholder `~~knowledge base`.